**`--drain-marker-file` for the Claude Code self-hosted runner**

`--drain-marker-file <path>` is an option of `claude self-hosted-runner`, added in Claude Code 2.1.271 on September 14, 2026.

```
claude self-hosted-runner --drain-marker-file <path>
```

If the file at that path existed when a SIGTERM drain took place, the runner reported its exit to the server as a host drain. The option affected telemetry only.